**Separate contexts for separate topics**

Public comments on a city's rezoning plan cover traffic, housing, parks and parking. A civic-tech developer's summarizer pushes all of it through one agent in one long conversation, where the four topics share a context and get handled in sequence.

Multiagent orchestration, a beta feature of Claude Managed Agents (header `managed-agents-2026-04-01`), lets one agent coordinate with others within a single session to complete complex work. The agents can act in parallel, and each has its own isolated context, so the one reading traffic comments is not also carrying the parks material. This helps improve output quality, and it can also improve time to completion.

The setup lives in the agent's definition:

```json
{
  "multiagent": { "type": "multiagent_20261001" }
}
```

On Amazon Bedrock, the block takes only the `coordinator` type.